Running two agents concurrently against one shared memory store requires separate filesystems when Claude Managed Agents sessions run on self-hosted infrastructure (a beta feature). The constraint comes from the mount path: both sessions need the identical directory for the store, and one filesystem can't serve both simultaneously. Extra machines aren't required, since many sandboxes fit on one host. Launching a dedicated sandbox for each session, known as the sandbox-per-session pattern, provides the separation without further setup.